# Briefing: Claude Host Specifics for MCP Apps

MCP apps are MCP servers that add interactive widgets, which the host renders in an iframe within the chat. The `build-mcp-app` skill in Anthropic's `mcp-server-dev` plugin records several details that matter when the host is Claude.

**Keys set on the tool.** Under `_meta.ui`, a tool's `resourceUri` names the `ui://` resource that the host renders for that tool's results. A tool may also carry `visibility: ["app"]`, which removes it from Claude's tool list. This is intended for widget-only helpers, for example a geometry or image fetcher that the widget reaches with `callServerTool`.

**Keys set on the resource.** `prefersBorder: false` drops the outer card border that the host draws, which applies on mobile. The `csp` key (content security policy) accepts `connectDomains`, `resourceDomains` and `baseUriDomains`, each declaring external origins. The default is block-all, so origins must be declared. The skill notes that `frameDomains` is currently restricted in Claude.

**Layout.** The host supplies `hostContext.safeAreaInsets: {top, right, bottom, left}`, measured in pixels. Widgets should honor these values so that they allow for device notches and for the composer overlay.

**Directory listing.** A submission must use OAuth or be authless (`none`). Static bearer authentication is for private deployment only and blocks listing. The submission also needs tool `annotations` and 3–5 PNG screenshots, and the skill's `references/directory-checklist.md` file holds the checklist.